The operations lead at a trade association runs a conference on Zoom Events. He wants a tool that sets up categories of admission, edits them, removes retired ones and changes the questions people answer when signing up. He asks which permission the tool needs.

The classic OAuth scopes reference in the Zoom plugin for Claude (repository anthropics/knowledge-work-plugins) lists `zoom_events_ticket_types:write:admin`, described as "View and manage event ticket types". An OAuth scope is a named permission tied to a set of APIs, and this one is associated with five:

- Create an event ticket type
- Update ticket type for an event
- Delete a ticket type
- Update registration questions for an event
- Update registration questions for ticket type

His plan maps directly onto that list: the first three handle the admission categories, and the last two handle signup questions, either for the whole event or for one ticket type.